Hana's language-tutoring app has exactly three buttons: "Correct my paragraph," "Explain my mistakes" and "Make a quiz." Students can ask for nothing else. For each button, Hana can sketch on paper what Claude should do first, second and third. She wonders whether she should still give Claude tools and let it plan freely.

A workflow is the better fit. A workflow is a series of calls to Claude that solves a specific problem through predetermined steps, and two conditions point to it. One is that the developer can picture the exact flow or steps Claude should go through. The other is that the app's UX constrains users to a set of tasks. Hana meets both, so she can code one sequence of Claude calls per button. An agent would be the choice if she were unsure which tasks students would bring.